A C++ programmer at a museum is planning a native Windows station for live curator talks. He wants to learn which parts of an existing sample have been checked and found sound.

The production review in the Zoom plugin's Video SDK Windows guide (Anthropic's knowledge-work-plugins repository) examined the Win32 sample, ZoomVideoSDK.Win32. It credited the sample with implementing all 80+ delegate callbacks in ZoomSDKManager.cpp, with consistent null checks on SDK pointers, and with try/catch blocks on all SDK calls. Device enumeration passed for using the proper SDK interfaces.

The review also approved the sample's use of the Canvas API, in which the SDK renders the video itself, through `startVideoCanvasPreview` and `subscribeWithView`. UTF-8 string conversion passed because `WideCharToMultiByte` was used correctly. These were the strengths; the same review also counted 4 minor issues in the sample and called it production ready with fixes.